On a Friday afternoon, Owen, a sales manager, is closing the Claude account he'd set up himself, now that he has a seat in his company's Team organization. He asked for a copy of his chats and expected a file to appear at once. Nothing did, so he plans to deal with it on Monday.

Waiting could cost him the link. With "Start fresh," the option that closes a personal account without moving work, choosing "Download your data" doesn't deliver the file on the spot. Anthropic emails the download link after the account closes.

That link expires after 24 hours and may work only once. Owen should watch his inbox and download the file right away. The file holds chats, projects, and memory, but not the original files he uploaded.